Team size, stack, timelines and non-negotiables are the constraints worth telling an AI collaborator about at the start of a project. The same document should state the product and its intended users, the writer's role and ownership, and the boundaries of AI involvement, meaning both the places AI is wanted and the places it is not. Those are the contents of a builder brief, the reusable context document in Claude Academy's "AI Fluency for builders" course.